Inference hooks don't apply to the model calls that certain Anthropic-run features make on their own. In a Claude Enterprise organization, those calls aren't governed requests and aren't sent to the endpoint, the AI security server that allows or denies requests. The organization sees the results of the calls but not their transcripts. Features in this group include Claude Approvals (beta), Claude Security scans (beta), Code Review (research preview), and smart reports.